**Does a customer need an encryption key of their own before they can bring a bucket?**

We run a platform on Claude and use Enterprise Frontier Safeguards (EFS). One of our customers already stores everything in Google Cloud Storage. A colleague told me that EFS only works with S3 and that bucket and key come as a mandatory pair. True?

**Answer:** Neither claim is right. Under EFS, your customer can hold their own bucket in either Amazon S3 or Google Cloud Storage, so their existing cloud is an option. The key is a separate decision: a key of the customer's own is optional, and they can hold the bucket without one.